**Who keeps an MCP area healthy**

Unstable tests, stale documentation, release and milestone planning, and escalated decisions in a given area of the Model Context Protocol (MCP) project all fall to that area's steward. The same person sees that proposals are refined, with ecosystem-wide impact considered, before Core Maintainers receive them. The job also includes learning real-world usage from stakeholders, representing community needs, speaking for MCP externally when appropriate, mentoring Members and preparing future stewards, and staying active in governance, GitHub issues and Discord. SEP-2148, the Final MCP Contributor Ladder dated 2026-01-15, assigns these duties to the Maintainer role.